A university research group runs its analysis code on shared Linux servers, and the students reach those servers from their laptops. Tobias administers the servers. Before approving the January desktop update, he wanted to write down exactly which server-side component versions went with it, so that his change record would be complete.

The Claude Desktop release notes carry a line meant for administrators of SSH hosts, the remote machines that the app connects to over SSH. For Claude Desktop v20.24353.0, released on 2027-01-05, that line listed these values:

- SSH helper version: `b1ed95ffed62b0c8bc4407649cafdd5df48a5df8`
- SSH host launcher contract for sessions: 1
- SSH host launcher contract for plugin commands: 2

Tobias can copy all three into his record under v20.24353.0, keeping each contract number next to its purpose: 1 belongs to sessions and 2 belongs to plugin commands.